Three volunteers maintain a food bank's shift-scheduling tool and want to call the Claude API from their terminals. One runs Linux, one has a Mac managed with Homebrew, and one prefers compiling tools himself. They need instructions that cover everyone.

The Anthropic CLI, `ant`, has an install route for each of them:

```sh
# Linux, WSL and macOS; no sudo
curl -fsSL https://platform.claude.com/install/ant.sh | sh

# macOS with Homebrew
brew install anthropics/tap/ant

# From source (Go 1.26.11+)
go install github.com/anthropics/anthropic-cli/v2/cmd/ant@latest
```

The script suits the Linux volunteer, needs no sudo, and would work equally in WSL or on macOS. The Mac user can choose between the script and the Homebrew formula. Building from source with `go install` requires Go 1.26.11 or later, so the third volunteer should check his Go version first.